**Q: What happens, step by step, to decide whether Claude keeps my picture at full size?**

The Claude API counts the image's visual tokens with `ceil(width / 28) * ceil(height / 28)`. An 800x600 image costs 29 * 22 = 638 tokens, and a 1000x1000 image costs 36 * 36 = 1296.

The image is then held against two caps: the long edge in pixels and the token count. Claude 4.7 and later models allow 2576 px and 4784 tokens, and all other models allow 1568 px and 1568 tokens. Both examples above fit either set, so neither is resized. An image that breaks either cap is downscaled to the largest size that preserves its aspect ratio and satisfies both caps together.